A team that wants its MCP (Model Context Protocol) server setup kept as configuration-as-code needs a file that is checked into the repository. Claude Code stores servers at three scopes (local, project, and user), and every one of them uses an identical JSON format for server entries. The project-scope file is the one that goes into the repository, which makes it the best candidate for hand editing. That file is `.mcp.json`, placed in the project root.